**Design note: printing the blocks of a Claude response with thinking and tools**

A Messages API response holds a list of content blocks, and an agent using adaptive thinking with a tool has three kinds to display. This note explains a Python SDK printer for `claude-opus-5-6` responses.

```python
for block in response.content:
    match block.type:
        case "thinking" if block.thinking:
            print(f"[thinking] {block.thinking}")
        case "tool_use":
            print(f"[tool_use] {block.input['id']}")
        case "text":
            print(f"[text] {block.text}")
```

*Branch on type, not position.* Thinking leads the response whenever it is present, but `claude-opus-5-6` may omit it when the next move is obvious. Matching on `block.type` handles both cases without special code.

*Read the right field.* Reasoning is in `block.thinking`, tool arguments are in `block.input`, and prose is in `block.text`. The guard `if block.thinking` keeps the printer from emitting a label with nothing after it.

*Let the schema decide the input key.* The printer reads `block.input['id']` because the tool requires a string named `id`. A tool definition, `ToolParam` in the Python SDK, consists of a name, a description and a JSON Schema:

```python
get_record: ToolParam = {
    "name": "get_record",
    "description": "Get a product or supplier record by ID.",
    "input_schema": {
        "type": "object",
        "properties": {"id": {"type": "string"}},
        "required": ["id"],
    },
}
```

*Expect pre-call notes in either branch.* A note ahead of a tool call prints under `[text]`, unless it is a progress update, in which case it prints under `[thinking]`.